**QuickDesign skill: exceptions to the no-music, no-subtitles lines**

The QuickDesign skill in anthropics/claude-plugins-community tells Claude to skip the lines "No music score. No subtitles or on-screen text." in Seedance reference-to-video (R2V) prompts in only two cases. The first is an explicit user request for music, phrased for example as "with a beat", "cinematic score" or "müzikli". The second is an explicit user request for burned captions, meaning text rendered into the video's pixels, with wording such as "with subtitles", "altyazılı" or "TikTok-style text overlay".